The tool search tool, which lets Claude 4.5 and later models find and load tool definitions on demand, has stable status on the Claude API, Amazon Bedrock, Claude Platform on AWS, Microsoft Foundry, and Claude Models on Google Cloud in both its Anthropic managed and Google managed forms. One condition applies to Amazon Bedrock's bedrock-runtime: the feature is stable there, but it is available through the InvokeModel API and not through the Converse API.